`restock`, a skill in Anthropic's Small Business plugin, works by chaining two other skills. `inventory-planner` decides what to buy, and `ap-processor` stages what it will cost. The skill describes the gap it closes as small and expensive: the reorder is figured out, the purchase order is drafted and the email is sent, but nothing is recorded anywhere. When the bill lands six weeks later, nobody can tell whether the price or the quantity was right.